**Does the dice UI in the MCP App quickstart have to parse that "Rolled 4d6" sentence to get its numbers?**

It doesn't. With the MCP App added, the `roll_dice` tool returns two things: a `content` text block, and a `structuredContent` object that the UI draws from. Call the tool on the local server to see both:

```bash
curl -sS -X POST http://localhost:3000/mcp \
  -H 'Content-Type: application/json' \
  -H 'Accept: application/json, text/event-stream' \
  -d '{"jsonrpc":"2.0","id":5,"method":"tools/call","params":{"name":"roll_dice","arguments":{"sides":6,"count":4}}}'
```

One run gave this result, and your rolls will vary because they're random:

```text
data: {"result":{"content":[{"type":"text","text":"Rolled 4d6: [1, 3, 1, 2] total=7"}],"structuredContent":{"sides":6,"count":4,"rolls":[1,3,1,2],"total":7}},"jsonrpc":"2.0","id":5}
```

The UI builds each die from `rolls` and its summary line from `count`, `sides` and `total`.